"We store nothing there, so adding our key should be the easy case," says the developer of a tool that writes radio weather scripts. The tool's Claude Platform workspace is on legacy zero data retention (Legacy ZDR), and he has scheduled the change for that afternoon.

The reasoning runs the other way. A customer-managed encryption key (CMEK) exists to encrypt stored data. Under Legacy ZDR on Claude Platform, Anthropic doesn't store prompts or responses, so a key can't be attached to that workspace.

To use CMEK, he needs a workspace that retains data: one switched to **Standard data retention** (30 days), or one using Enterprise Frontier Safeguards (EFS, in beta), where Anthropic encrypts Sealed Safety Data under the key before writing it to the customer's bucket. The change deserves more than an afternoon's thought, since a workspace with a key can't have retention turned off later.